**Five mistaken beliefs about `ant beta:sessions connect`**

This `ant` CLI command attaches to a Claude Managed Agents session, either in the terminal or, with `--web`, in a browser viewer served by the CLI.

**"Ctrl+C in the terminal view kills the session."** It only detaches. So does Ctrl+D on an empty input line. The session goes on running, and a later connection brings back the whole history.

**"Both views show the same thing."** In a multiagent session they differ. The terminal follows the primary thread alone, including messages between the agent that the session runs and the agents it delegates to. The browser viewer follows all threads.

**"The `--web` URL can be bookmarked and reused."** It opens a single time, and only in the 2 minutes after it is printed. The tab that opened it can be reloaded, but viewing the session anywhere else means running the command again.

**"The browser page holds my credentials."** They never leave the CLI. The page sends its requests to the local `ant` process and nowhere else, and that process calls the API.

**"A 'File not found' tab has used up my URL."** The latest version of `ant` launches the viewer by way of a file in the system's temporary directory, which redirects to the URL. A browser without access to that directory shows "File not found" or `ERR_FILE_NOT_FOUND`. The failed attempt isn't counted as an opening, so pasting the URL into the address bar within the 2 minutes still works.